**I want to add a reference source to the healthcare fraud-detection skill and the file is a mess. My plan is to keep stacking `read_csv` options until it parses. Is that the recommended approach?**

It isn't the preferred one. The `scripts/CLAUDE.md` file of the fraud-detection skill in Anthropic's anthropics/healthcare repository says that for a messy source you should prefer a `preprocess` step, a function that runs before ingest and emits a clean CSV, over piling on more `read_csv` options. It gives two reasons: the resulting CSV is greppable, and the ingest stays uniform.

For a new source that already has a clean header, the same file says to just add this:

```
ingest:{table, glob}
```